A computer science student nearing graduation asks his mentor what an engineer does all day once an AI writes most of the code.

The mentor points to Nicole Hedley, co-founder of Headstart, an AI-native software development company that builds enterprise software for clients. In Anthropic's case study on Headstart, Hedley said: "Claude does 90 to 97% of the code implementation so I can focus my time on architecture design & problem solving."

Her sentence splits the job in two. Implementation, the writing of the code itself, goes almost entirely to Claude. Architecture design, deciding how a system is structured, stays with Hedley, along with problem solving. The case study places Claude's ability to generate nearly all of the required client code automatically at the core of how Headstart's development process changed. The 90 to 97% figure is Hedley's own account of her work.